A ferry operator's booking app is maintained by a small engineering team whose company runs on Claude Enterprise. Its lead developer has heard that daily coding numbers, such as commits and pull requests per person, are only for organizations that use the Claude Platform, so she is about to give up on her report.

Both of Anthropic's product analytics APIs carry Claude Code metrics. For her company, the Claude Enterprise Analytics API fits: its user activity data includes per-user daily Claude Code sessions, commits, pull requests, lines of code, and tool actions. She calls it with an Analytics API key created in claude.ai.

Organizations on the Claude Platform use the Claude Code Analytics API instead, with a Console Admin API key. It reports, for each user and day, sessions, lines of code, commits, pull requests, tool acceptance, and estimated cost by model.